Working through her Claude deployment checklist, Ingrid reaches the line about how long data is kept. She is a systems administrator, and she wants a worked case of how a company picks that window when its teams differ.

Claude Academy's Claude Enterprise course gives one in its example company, Pluto. Pluto's retention setting is organization-wide, and Pluto sets it to the shorter window that its regulated function, Payments & Trust, requires. That one function is the reason the whole organization runs on the shorter window. Pluto pairs it with the Compliance API turned on and a named reader in the security review.

Retention is one of the four hard-to-undo settings in a Claude Enterprise rollout, so Ingrid makes sure that it is either decided or with an owner and a decide-by date before her stakeholder kickoff.